**How should I clean up a container's environment so the Anthropic SDK really uses Workload Identity Federation?**

Remove the credential variables that outrank it. When `ANTHROPIC_API_KEY` or `ANTHROPIC_AUTH_TOKEN` is set, it takes precedence, and the SDK authenticates with it instead of exchanging your identity provider's JWT for a federated token. Setting the variable to an empty string is not a safe way to disable it: an exported empty value can still win its precedence slot, and authentication then fails with an empty credential. Delete the variables outright:

```bash
unset ANTHROPIC_API_KEY
unset ANTHROPIC_AUTH_TOKEN
```

Apply the same rule to any credential variable that you want ignored: `unset VAR`, not `VAR=""`.